**Q: Our agency is about to start search analysis for several clients. Does the SEO Toolkit & AI Visibility - Automations.app plugin have anything for sorting out permissions and keeping each client's data apart?**

Yes, the skill for that is `agency-data-scope-register`. The plugin's Claude marketplace listing says it plans client search analysis with verified owner permissions and separate datasets. It works from five inputs: the sources the client has approved, the exact properties involved, the user roles, the purpose of use, and the retention rules. As listed, it is a planning skill, and the sources it takes are specifically client-approved ones.